When review findings on pull requests prove incorrect, a team can demand proof before that kind of finding is posted. For claims about how code behaves, the team might insist on a `file:line` citation in the source code and rule out inferences drawn from naming. This evidence requirement is written in `REVIEW.md`, the review instructions file for Claude Code's Code Review. Certain instructions there depend on the root file sitting on a protected default branch.